**Worked Example: One Column of a Large Table**

Anthropic's April 2026 article on agent harness design uses a simple case to show who should orchestrate tool calls. The agent harness is the software scaffolding around the model, and the task is to read a large table in order to reason about a single column.

**Approach 1: every result returns to context.** The whole table lands in Claude's context window, and Claude pays the token cost for every row it doesn't need. Anthropic says that processing tool results as tokens can be slow, costly and unnecessary when the result only has to be passed to the next tool, or when only a small slice of it matters.

**Approach 2: hard-coded filters.** Tool design can tackle the problem with fixed filters. The harness, however, is still making an orchestration decision that Anthropic says Claude is better positioned to make.

**Approach 3: code execution.** With a bash tool or a language-specific REPL, Claude writes code that expresses the tool calls and the logic between them. Claude chooses which results to pass through, filter or pipe into the next call, and only the output of the code reaches its context window.

In the third approach, orchestration moves from the harness to the model. Anthropic argues that because code is a general way to orchestrate actions, a strong coding model is also a strong general agent. Its evidence comes from BrowseComp, a non-coding benchmark that tests agents' ability to browse the web. Letting Opus 4.6 filter its own tool outputs took accuracy from 45.3% to 61.6%.

Bash also underlies other features. According to the article, Claude Code is grounded in the bash and text editor tools, and programmatic tool calling, Agent Skills and the memory tool are all built from that pair.